A short, accurate recap sent within hours of a meeting beats a careful one sent Monday. On that reasoning, the first follow-up leaves on the day of the meeting, using at most 100 words to record the agreement, the next steps, and who owns each task. If nothing has moved seven days later, a second note of 50 words or fewer names the specific next step. A promised proposal is passed to another skill, `proposal-builder`. These rules make up the two-message, 10-day post-meeting pattern of outreach-composer in Anthropic's Small Business plugin.